**curl one-liner to run a Claude API deployment immediately? What goes in the JSON body?**

Nothing goes in the body. The example call to the beta Run Deployment Now endpoint is a POST with no payload, and it states that with `Content-Length: 0`:

```bash
curl https://api.anthropic.com/v1/deployments/$DEPLOYMENT_ID/run \
    -X POST \
    -H 'Content-Length: 0' \
    -H 'anthropic-version: 2026-10-21' \
    -H 'anthropic-beta: managed-agents-2026-04-01' \
    -H "Authorization: Bearer $ANTHROPIC_API_KEY"
```

Set `DEPLOYMENT_ID` to the unique identifier of the deployment and `ANTHROPIC_API_KEY` to your API key, which travels as a bearer token in the `Authorization` header. A successful call returns a `BetaManagedAgentsDeploymentRun` object describing that execution.